Learning that `not` or `minimum` is rejected in a response schema for Claude tells you something about tool schemas too: a tool with `strict: true` can't use those keywords either. JSON outputs and strict tool use accept standard JSON Schema under restrictions they hold in common, and Claude 5.5 and earlier models depart from those rules and limits in some respects. The shared restrictions are known as the JSON Schema limitations of structured outputs.